**Q: If I mark a reminder with `clear_at`, am I supposed to clean it out of the history myself afterward?**

Leave it in. Deleting an injected reminder on the next request changes the prefix and invalidates the Claude API prompt cache, which is the problem this feature solves. A system message with `clear_at: "next_user_message"` is scoped to its turn and stays in the transcript you resend.

It needs the beta header `mid-conversation-system-clear-at-2026-08-21` and one of these models: Claude Opus 4.8, 5, 5.5 or 5.6, Fable 5, 5.1 or 5.2, Mythos 5, 5.1 or 5.2, Sonnet 5.5 or 5.6, or Haiku 5.5.

Without the beta, put the reminder in a text block after the `tool_result` blocks in the user message, and keep the earlier copies there too.